**Q: I set Chrome as my preferred browser for Claude. If it isn't available when a task runs, does the task just fail?**

No. When your organization has both browsers turned on and your preferred one isn't available, Claude continues with the other. In your case it moves from Claude in Chrome to the built-in browser in Claude Desktop, and the fallback works in the opposite direction too.

Naming a browser in your request changes this. If you asked for a specific browser by name, Claude asks you before switching. Note that the built-in browser is separate from your own browser, so Claude doesn't see your Chrome logins there unless you choose to import them.